**Q: I pushed the profile with `forceLoginOrgUUID`. Is there anything left to do on the device, and what will someone see if they try a personal account in Claude Desktop?**

One step remains: restart Claude Desktop after the managed profile reaches the device. From then on, a user who signs in to standard Claude Desktop with an account that isn't in your organization sees the message "This account is not approved by your enterprise admin". The only action available to them is to log out. `forceLoginOrgUUID` holds your Claude organization's ID, and devices should be on Claude Desktop 2.37337.0 or later, because earlier versions ignore the Enterprise Admin Console when the key is set.